**Side by side: Anthropic's two `hillclimb` searches on tau2-bench retail**

`hillclimb` is the Claude API skill's command for searching agent configurations by measurement. Anthropic ran it twice on September 6, 2026, with prompt caching on, and pass rates come from 57 held-out tasks.

| | First search | Second search |
| --- | --- | --- |
| Start | Claude Opus 5, default effort | Claude Sonnet 5, default effort |
| Starting result | 76.0% at $0.142 USD | 79.5% at $0.062 USD |
| Verdict floor | 43 of 57 | 45 of 57 (78.9%) |
| End | Claude Sonnet 5 at `low`, one prompt edit | Nothing kept |
| Spend | $179 in evaluation runs, $228 in its own tokens | About 19 evaluation runs, $120 |

The first search changed only effort, model and prompt. Its plan froze the tasks, temperature, caching, grader and user simulator, and its last pre-approval question estimated one pass as 114 cases x 1 rep on `claude-opus-5`, roughly 22 minutes.

That search cut cost per task by 61%, and its accuracy result was narrow. Three fresh runs of the final setup scored 74.3%, which is 1 task in 57 below the start. The score cleared the 2-point band set beforehand by 0.14 of a task, yet it fell short of the 43-of-57 floor used for verdicts. In agent tokens alone, a task went from $0.135 to $0.047, or roughly $1,350 to $470 USD a month at 10,000 conversations.

The second search started much cheaper and found no qualifying change. Its cost candidates were `low` effort, two prompt edits, and both together. Each scored 77.2%, under the floor, and their savings of 10% to 14% missed the 15% cost gate.